**How does Claude actually get into GitHub when it's used from Slack with a Bundle? What decides which repos are even eligible?**

Claude goes through its GitHub App, which is installed in a connected GitHub organization. That installation determines which repositories the GitHub App reaches. A Claude Tag Bundle, which gives Claude repository access wherever you attach it in Slack, has to work within that reach: each repository you add must be in a connected GitHub organization, where the GitHub App reaches it.

So before adding `acme/web` through the Claude Tag API (beta, Claude Enterprise organizations only), confirm two things: that `acme` is a connected GitHub organization, and that the App's installation there reaches the repository.